**Starting a session in WSL when the prompt box isn't centered**

A Windows user who wants a new Code tab session to run in Ubuntu or another installed WSL 2 distribution follows steps that depend on the Claude Code Desktop layout. If the prompt box appears anywhere but the middle of the window, look directly below it, or above it in the earlier layout. The control there is the environment selector, and the distribution is picked from the entries under its **WSL** heading.